With customer-owned storage on Amazon S3 in Enterprise Frontier Safeguards (EFS, in beta), AWS CloudTrail gives you a record of Anthropic's use of your roles. You create those roles in your own cloud account to give Anthropic access to the bucket. Your account's logs then record each time Anthropic assumes one of them.